Centralized Management enrollment is one of two conditions for creating a new admin key that works across all organizations under a parent organization. The other is that the parent organization includes a Claude Enterprise organization. If either is missing, create a separate key in each organization. Keys that already work across all organizations, whether they came from claude.ai or the Claude Console, keep that access.